**Itemizing Claude cost without parsing a string (Python)**

To itemize Claude spend by model, kind of cost, kind of token, context window, tier, inference geo, and speed, name those dimensions directly. All seven fit in a single call to the beta Usage and Cost Analytics API, here through the Anthropic Python SDK:

```python
client = anthropic.Anthropic()

rows = client.beta.organization.analytics.cost.list(
    starting_at="2026-09-01T00:00:00Z",
    ending_at="2026-09-08T00:00:00Z",
    group_by=[
        "model",
        "cost_type",
        "token_type",
        "context_window",
        "service_tier",
        "inference_geo",
        "speed",
    ],
)
```

This grouping stands in for what the legacy cost report offered through `group_by[]=description`. The newer API returns no `description` field at all.